# Briefing for non-lawyers using the closing-checklist skill near closing

This briefing is for a user whose role is set to Non-lawyer in Anthropic's claude-for-legal corporate-legal plugin and who runs its closing-checklist skill as a deal approaches its close.

**What the skill will not do for you.** It states three limits. Obtaining consents, filing forms and drafting documents are outside its work; it tracks that those things need to happen. Deciding what is blocking belongs to the purchase agreement, which the skill reads. Closing the deal is not its job either, though it tells you when you can.

**What happens when you ask for a "ready to close" certification.** The skill has Claude ask whether you have reviewed the matter with an attorney, and the final certification waits for an explicit yes.

**What to bring to the attorney.** If no review has happened, the skill supplies a brief. It contains the full list of conditions precedent, showing what is done, in progress and not started. It flags items whose proof of completion is thin or absent, and any waivers or side letters required for items that will not close in time. Open questions are included too, such as counterparty consents still pending and any MAC (material adverse change) or bring-down risk.

**What to ask.** Three questions are suggested. Is this ready to call closed? Are any conditions being walked past that shouldn't be? What needs to go on a schedule of exceptions?

**How to find a legal professional.** Contact your professional regulator for a referral service:

- United States: the state bar
- England & Wales: the SRA or the Bar Standards Board
- Scotland, Northern Ireland, Ireland, Canada, Australia: the Law Society
- Elsewhere: your jurisdiction's equivalent